**Our gateway exposes a routing alias, and the model behind it takes 500K tokens. Claude Desktop compacts my conversations around 200K anyway. Is there a setting to tell it the real size?**

Yes, the environment variable `CLAUDE_CODE_MAX_CONTEXT_TOKENS`. Through an LLM gateway, a Claude Desktop session can't read the model's real context window from the provider, so it assumes 200K tokens for a model ID that it doesn't recognize, such as an alias whose `inferenceModels` entry has no `behavesAs`. An administrator declares a window other than 1M tokens by setting the variable, here to `500000`, in the `env` block of Claude Code managed settings on each device. It covers all such unrecognized IDs on the device. New managed settings can replace Claude Desktop's policy, sandbox included, so use the "Add a key to Claude Code managed settings" procedure.